**Guessing a name for the panel**

Dmitri wants his inventory tracker to open beside the Claude conversation. He guesses at a name and asks for the mode `sidebar`. His click handler fails with an error instead of moving anything.

The tracker is an MCP App, and its rendered UI in Claude is a view. When a view passes `requestDisplayMode` a value that the MCP Apps SDK doesn't define, no `mode` is returned and the promise rejects with an invalid params error. An ordinary refusal behaves differently: the call resolves with the view's existing mode.

The SDK defines `inline`, `fullscreen`, and `pip`. Claude's side panel uses `fullscreen`, so Dmitri requests that mode directly inside the click handler. Where the panel can't open, the view opens full screen if Claude offers that mode.

```ts
const { mode } = await app.requestDisplayMode({ mode: "fullscreen" });
```